**Decision Guide: Cameras and Venue Rules at Code with Claude**

An attendee at Code with Claude can check a planned action against the conference's Code of Conduct with these questions.

**Is the session marked confidential or no-recording?** Certain sessions will carry such a designation and will be clearly marked, and attendees must comply. Unauthorized photography, recording or streaming of a session marked confidential is listed as unacceptable behavior. Participants are also expected to respect the intellectual property and confidentiality designations of all sessions and materials.

**What is the photograph for?** Attendees may photograph the conference for personal, non-commercial use only. Commercial photography or recording requires prior written consent from Anthropic.

**Who is holding the camera?** When it is Anthropic or its designated representatives, attending the conference counts as consent to being photographed, filmed or recorded for marketing, promotional and educational purposes, as set out in the Conference Terms & Conditions. Harassing photography or recording of any attendee without consent is strictly prohibited.

**Is the area designated for the activity?** Smoking or vaping outside areas designated for that purpose is unacceptable, and so is having an open alcohol container outside a designated area. Excessive intoxication, possession of any illegal substance, and destruction or vandalization of personal property, venue property or conference materials are listed as unacceptable with no exception for location.

**Has a staff member made a request?** Participants are expected to comply with all requests from conference staff and venue personnel. Unlawful acts and behavior that violates venue rules or staff instructions are unacceptable.

**Does the action affect other people?** The Code expects respect and consideration toward all participants, and it asks anyone who notices a dangerous situation or a person in distress to alert staff.